For a film-festival guide, a developer keeps a table of every Claude tool in use with a column for its data-retention status. The row for reading screening pages from links turns out to need more than yes or no.

The web fetch tool is eligible for Zero Data Retention (ZDR), with restrictions that apply to Covered Models. Version matters too. `web_fetch_20260209` and later versions are not eligible for Legacy ZDR or EFS ZDR by default, because they use dynamic filtering, where Claude writes and runs code to trim fetched content.

The workaround is to turn dynamic filtering off by setting `"allowed_callers": ["direct"]` on the tool:

```python
tools=[{
    "type": "web_fetch_20260318",
    "name": "web_fetch",
    "allowed_callers": ["direct"],
}]
```

With that setting, the guide gives up the token savings that filtering provides. Website publishers might still retain request data, such as fetched URLs, under their own policies.